A subtitle-translation studio has a regression suite in which the app overwrites old draft translations inside the chat history. The suite passes on Claude Opus 5 and on Claude Sonnet 5.5, and the team takes that as clearance for Claude Opus 5.6.

Neither run is proof. On Claude Opus 5.6, the Messages API runs a prefix check: when a thinking block is sent back, the `system` prompt, `tools`, and messages before it must be unchanged, or by default the request returns a "bound to a different conversation" 400 error. That check doesn't run on Claude Opus 5, 4.8, 4.7, 4.6, 4.5 or 4.1, or on Claude Sonnet 5. On Claude Opus 5.5 and Claude Sonnet 5.5, the same request might return no error.

The studio should replace the overwrite with an append-only pattern and run the prefix check test on Claude Opus 5.6 itself.